Claude Managed Agents supports geographic pinning at the agent level, and a US pin has a price. When an agent's model configuration sets `inference_geo` to `"us"`, model requests in sessions running that agent are served from US-based infrastructure and priced at 1.1x the standard rate. This is the multiplier that US-only inference carries on Claude 4.6 and later models. The pin can be overridden per session at session creation, and an agent with no pin follows the workspace's default inference geo on each request.